Having Claude check whether a part is in stock on a supplier's site or fill out an online form doesn't have to tie up Chrome. Claude can do the opening, reading, clicking, and typing in a panel beside the task, where every step is visible as it occurs and where tabs and history are kept apart from those of the person's usual browser. That panel is the built-in browser of the Claude desktop app.